Straight after tidying up workspaces from her terminal, a developer of a genealogy research assistant runs her Python test that asks Claude to summarize a census record. It worked that morning; now it is refused. The only change is the elevated login still active in the shell.

She had logged in with `ant auth login --profile admin --scope "org:admin"` and exported the result as `ANTHROPIC_AUTH_TOKEN`. A token holding only the `org:admin` scope is for managing the organization through the Admin API (`/v1/organizations/*`). It doesn't work on the Messages API, so it cannot send prompts to Claude. An Admin API key (`sk-ant-admin...`) has the same limit.

When the admin work is done, she drops the token and reactivates the profile that was active before the login (hers is called `dev`):

```bash
unset ANTHROPIC_AUTH_TOKEN
ant profile activate dev
```

The summarization test then needs a credential meant for the Messages API.